A completion badge sits at the very end of the outline of "Claude with Amazon Bedrock", a Claude Academy course, and 8 quizzes come before it. Learners meet a quiz on working with the API, then quizzes on prompt evaluations, prompt engineering and tool use. Quizzes on Retrieval Augmented Generation, features of Claude and Model Context Protocol follow. A final assessment quiz brings the total to eight.